**Limiting Claude to chosen skills in an Agent SDK session**

When Claude should be able to invoke a few skills and no others in the main conversation of a Claude Agent SDK session, you name the permitted ones. How to write each name depends on the skill's origin. For skills you authored, use the name of the directory that holds the `SKILL.md` file. For plugin skills, use the two-part form `plugin:skill`. These names go into the `skills` option, shown here in TypeScript:

```typescript
const options = { skills: ["pdf", "docx"] };
```